Over 15,000 connectors and plugins were in the Claude Marketplace as of December 2026, and they link business tools to Anthropic's proactive work agent. When a site lacks a connector, the agent can fall back on a remote browser of its own. Two further kinds of access depend on the user's choice: computer use on the Mac is opt-in, and selected files can be shared on a read-only basis. These are the routes by which Claude Duet reaches a user's tools and files.